**Q: My conversation was already cached on one Claude model. Why does retrying it on another model after a refusal cost more, and what does fallback credit change?**

Prompt caches are separate for each model. The fallback model has never stored your conversation, so the retry writes it into that model's cache, and a cache write is priced higher than a cache read.

Fallback credit, a beta feature of the Messages API (`fallback-credit-2026-07-01`), addresses that gap. The refusal supplies a token, and when the retry includes it, the portion that the first model had read from its cache is charged at the read price. Nothing else is discounted: you pay the normal price for the refused request and for the retry's remaining tokens.